**Why a scripted Claude Code run doesn't publish a page**

A script of yours that invokes Claude Code with `-p` won't publish a page to claude.ai by default, and neither will a `-p` run typed into your own terminal. The default is the same under the GitHub Action, in the Agent SDK, and in MCP-server contexts. Setting `CLAUDE_CODE_DISABLE_NONESSENTIAL_TRAFFIC` has that effect too. In each of these cases the artifacts feature of Claude Code, which handles such publishing, starts out turned off.